Right after a launch, a Claude Desktop device that belongs to an Enterprise Admin Console organization may connect with a different SSH client from the one that the console specifies. Until the console's configuration is downloaded, nothing is pinned: the built-in client handles connections on Windows, and the device's OpenSSH client handles them on macOS and Linux. Once the download completes, the console's `sshTransport` and `sshClientPath` apply, with the default filling in for either key left unset. Values from the former profile or its bootstrap server aren't used.